**Q: Two of our deploy jobs sometimes edit the same Claude Managed Agents agent. How do we stop one from silently overwriting the other?**

Pass `version` in the body of the beta Update Agent request (`POST /v1/agents/{agent_id}`). It holds the agent's current version, which you take from a create or retrieve response. The value is an int32 and must be at least 1 when specified.

```json
{
  "description": "updated",
  "version": 1
}
```

When `version` is supplied, the request fails if the number does not match the server's current version of the agent. That check is what guards against concurrent overwrites. If your jobs leave `version` out, the update is applied unconditionally, so both jobs should send it.